Twelve people over several weeks, against close to 300 workers in one nationwide voice survey: Sachi Shenoy uses this comparison to show what Claude changed for a small research team. The 12-person focus group came two years before the survey and was run by the same staff. The survey, with Claude as its engine, fed a research paper on job quality, and Shenoy said it surfaced the same depth of information in much less time. Shenoy is Chief Data Officer of Pacific Community Ventures, whose Claude case study reports these figures.